**Q: I assumed the deal-screening skill from Anthropic just spits out a yes or a no. Is that all you get?**

You get more than a binary answer. The quick assessment, Step 3 of the deal-screening skill in the anthropics/financial-services private-equity plugin, offers three possible verdicts: Pass, Further Diligence or Hard Pass. Next to the verdict, Claude is told to write a bull case of 2-3 bullets on why this could be a good deal, and a bear case of 2-3 bullets on key risks and concerns. The assessment ends with key questions, meaning what you'd need to answer on a first call.